# Review Comments on a Custom `issue_refund` Tool

*Context: a pull request gives a Claude Managed Agents (beta) agent, running on `claude-sonnet-5-5`, a custom tool named `issue_refund`. The same agent reads incoming customer messages.*

**Comment 1: the sandbox does not contain this tool.** The description says the tool is "sandboxed like everything else." Custom tools run in our application, not in the sandbox. Our handler code is what limits them.

**Comment 2: the permission policy depends on our handler.** A permission policy on a custom tool limits it only if our code acts on the outcome of each call. The handler in this change issues the refund without checking that outcome, so the policy restricts nothing here. Please make the handler act on it.

**Comment 3: customer messages are untrusted input.** A message could hide instructions meant to steer the agent, which is called prompt injection. Claude, the model family that `claude-sonnet-5-5` belongs to, is inherently resilient to it, but model behavior does not count as a security control. We need settings that limit the damage if one attempt works. Three controls address untrusted input steering an agent:

- Give the agent the smallest tool set.
- Keep untrusted input away from powerful tools. Here, one agent has both the messages and the refund tool.
- Require approvals for risky actions, such as a refund.

**Comment 4: the payment key is too broad.** No Managed Agents security setting reduces what a key may do. Restrict its permissions at the payment service that issued it. Those settings do not secure custom tools, MCP (Model Context Protocol) servers, or self-hosted infrastructure either, so securing this handler is our job.